"Claude in Academy is off for your organization" is a message that a Team or Enterprise user may see in Claude Academy. It refers to the organization setting that controls whether users can use Claude while they learn. The fix is to ask an owner of the organization to turn the setting on. A person who uses Claude with more than one organization should also check that they're signed in to the right one.